**If I offer sign-in with Claude on my connector, does it replace my own login page? I'm worried existing customers get locked out.**

Your login page stays available. On the plans and apps that support the option, a person who adds your MCP connector first sees a dialog box in Claude asking **How do you want to sign in?** It has two choices:

- **Continue with Claude** lets the person sign up or sign back in with their Claude account.
- **Use a different login** opens your usual login page.

Customers who sign in with another email, Google, or a work sign-in pick the second choice and reach your page. Sign-in with Claude for connectors is in beta and is for remote connectors with a Verified listing in the Connectors Directory.